**Our platform team hasn't decided yet whether we'll reach Claude directly or through a cloud provider. If I start the Python service now, am I locking us in to one library per vendor?**

One library covers the options. The Anthropic Python SDK, installed with `pip install anthropic`, gives Python applications access to the Claude API and also integrates with five cloud platforms: Amazon Bedrock, Claude Platform on AWS, Claude Models on Google Cloud (Anthropic managed), Claude Models on Google Cloud (Google managed), and Microsoft Foundry. The AWS and Google Cloud integrations are added as pip extras, while Foundry support ships in the base package. The SDK handles both synchronous and asynchronous operations, and it supports streaming responses. Python 3.10 or later is required.

```bash
pip install anthropic
```